**Pre-launch questions for a Linked billing app**

Linked billing is a beta feature of Claude Platform OAuth on the Claude API: customers pay for your product's Claude usage through their own Claude organization. These questions are worth settling before customers link to your OAuth app.

**What should the Claude Console show when setup is complete?**
The app's page carries no warning that the app can't authenticate. Four items appear on **Client authentication**: your identity provider, the **Expected audience**, the operator service account (the non-human account that bills customers), and the default workspace. On **Permissions**, `billing:attribution` is turned on under **Billing**. **Offline access** is on too if you opted for refresh tokens, which get new access tokens without asking the customer.

**How many JWTs does my back end need?**
That depends on the audience of the operator's federation rule, the rule that lets the back end call the Claude API as that account. Left blank, it usually won't equal the app's **Expected audience**, and you then need two JWTs.

**Can I enable Offline access after launch?**
Yes, at a cost. Customers who are already linked must each approve again before you receive a refresh token for them, and they stay linked while doing so. Turning it on beforehand avoids that round.

**Can I replace the operator later?**
Once customers are linked, a replacement stops their OAuth tokens from billing. Archiving the operator goes further and stops all billing as your app.

**The Permissions tab lists `org:billing_attribution`. Can I remove it and restore it if needed?**
No. That scope is deprecated, and once you remove it you can't undo the removal.